Customers of a camera-rental shop compare lenses through a PHP chat window. Claude's search tool returns lengthy spec sheets, and the developer wants them cached for later requests. He can't find a place to add one extra field to the result that the SDK sends back.

No such place exists: the PHP SDK's tool runner (beta), which executes tools and continues the conversation, has no callback to mutate the `tool_result` block it generates. To add `cache_control`, which enables prompt caching, run the tool yourself, build the block and hand it over with `pushMessages()`.

```php
foreach ($runner as $message) {
    $toolResults = [];
    foreach ($message->content as $block) {
        if ($block instanceof \Anthropic\Beta\Messages\BetaToolUseBlock) {
            $toolResults[] = [
                'type' => 'tool_result',
                'tool_use_id' => $block->id,
                'content' => $searchDocuments->run($block->input),
                'cache_control' => ['type' => 'ephemeral'],
            ];
        }
    }

    if ($toolResults !== []) {
        $runner->pushMessages(
            ['role' => 'assistant', 'content' => $message->content],
            ['role' => 'user', 'content' => $toolResults],
        );
    }
}
```

Pushing skips the runner's automatic append for that turn.